"Unified Claude: What it means for admins" is an on-demand webinar from Anthropic. Its intended audience is admins and security teams. As Chat and Cowork merge into a single Claude experience, the session looks at what is changing for their organization and when it changes, and it aims to leave attendees knowing exactly how to make the switch.